# IAM Identity Center in a named-profile deployment of Claude Desktop on 3P

A named profile, set with `inferenceBedrockProfile`, lets Claude Desktop on 3P reach Amazon Bedrock for developers who already use the AWS CLI. The approach yields per-user identity in CloudTrail, at the cost of two prerequisites on every device: AWS CLI v2 and a pushed `~/.aws/config`. IT may distribute the config file directly. Once a session expires, the app runs `aws sso login` for the user.

The per-user AWS credentials come from IAM Identity Center, as they do for in-app AWS sign-in. What those credentials allow is defined in a permission set with an inline policy for Amazon Bedrock inference. At minimum the policy reads:

```json
{
  "Version": "2012-10-17",
  "Statement": [{
    "Effect": "Allow",
    "Action": [
      "bedrock:InvokeModel",
      "bedrock:InvokeModelWithResponseStream"
    ],
    "Resource": "*"
  }]
}
```

After creating it, the administrator assigns the permission set to the AWS account hosting Amazon Bedrock and adds the users or groups who should have access. Deployments built on a bearer token or on identity provider sign-in do not create a permission set.

AWS setup ends with four values for device configuration, recorded from the IAM Identity Center **Settings** page:

| Value | What to note |
| - | - |
| AWS access portal URL | The form is `https://d-xxxxxxxxxx.awsapps.com/start`, or a custom subdomain. |
| Identity Center region | This is where Identity Center is enabled, and it may differ from the Amazon Bedrock region. |
| AWS account ID | It has 12 digits and belongs to the account that the permission set was assigned to. |
| Permission set name | This is the name given to the permission set at creation. |